**I assumed that enabling Bash sandboxing in Claude Code hides everything outside my project, so commands can't see my credentials anymore. Is that how it works?**

It isn't. With Bash sandboxing on, Claude's shell commands can by default still read most of your files, and that includes many credentials. The default limits are narrow for writing, where commands get the folder you started Claude Code in plus a temporary folder, but reading stays broad.

If certain files should be unreadable to sandboxed commands, you can deny access to those specific files. The sandbox governs shell commands only. Claude Code runs the built-in Read tool itself, outside the sandbox, so your permission rules and permission mode decide which files that tool can open.